**Python SDK: which call invalidates a worker's token for one session on self-hosted Claude Managed Agents?**

`client.beta.environments.work.stop` with `force=True`, run as an administrator. It force-stops the session's work item, which is the session's entry in its environment's queue, and that ends the worker's token for the session. Pass the session ID and the environment ID:

```python
client = Anthropic()

work = client.beta.environments.work.stop(
    "sesn_local_011CZkZAtmR3yMPDzynEDxu7",
    environment_id="env_local_01595EKxaaTTGwwY3kyXdtbs",
    force=True,
)
print(work.state)
```

Confirm that the printed state is `stopped`. If the session has been deleted, the call gets a `404` error. In a manual sandbox stop, this comes after stopping the sandbox itself and before revoking and replacing the credentials that the sandbox could read.